Tab and Shift+Tab do different jobs in Claude Docs depending on where the cursor is. On a list line, Tab indents and Shift+Tab outdents. In a table, Tab goes to the next cell and Shift+Tab goes to the previous cell. List lines also accept bracket shortcuts: Cmd+] (Ctrl+] on Windows) indents, and Cmd+[ (Ctrl+[ on Windows) outdents.